An admin's action and a policy file are the two things that bring Anthropic's beta pull request agents into play. Without a policy file in the repo, the approval agent, Claude Approvals, does not run there. Until an admin switches it on, the agent that works on feedback and failing checks, PR Steward, remains off. Both agents are part of Claude Ship for GitHub.